Rebuilding a memory store from an untouched prompt might shift an eval score further than any plausible single edit would. A hill-climb on that Claude-powered app cannot proceed with one build per variant, and more repeated runs over the same build will not help. Two changes to the setup do. The developer can move the tuned lever nearer to the score. Alternatively, each variant can be generated K times, with variants compared on the average across their builds, a comparison known as build-pooled means.